**Still getting billed by our CI provider for a job I marked `failed`**

*We use async tools on the Claude Messages API. I sent a `tool_result` with `status: "failed"` for a remote build, but the build ran to the end on our CI system. Bug?*

That's the expected behavior. With async tools, your application runs the work and reports on it through `tool_result` blocks, and the API learns a call's state only from the conversation. A `failed` result tells Claude that the call has ended and does nothing more. The API has no link to your CI system, test runner or remote job, so the work continues. Cancel the build in your own code, and write the `failed` result too, so the conversation matches reality.